`parsedOutput()` returns `null` in the Claude PHP SDK when the message was built by `MessageAccumulator`, the class that assembles a streamed response. Code that streams and expects a `StructuredOutputModel` must parse the text block itself: decode the block's text as JSON and pass the array to the model class's `fromArray`. Here `Person` is such a class and `$block` is the text block.

```php
$person = Person::fromArray(json_decode($block->text, true));
```